Empowering domain experts across departments is the reason organizations are encouraged to carry agentic coding, the practice of orchestrating AI agents that write code, past the boundaries of engineering. This is item three of four areas flagged for immediate attention in 2026 planning. The recommendation belongs to Anthropic and is set out in its 2026 Agentic Coding Trends Report.